# Case study: a gateway that attached one `fallbacks` list to everything

An internal gateway forwarded Claude requests to several models and platforms, and it added the same `fallbacks` list to each one. That field belongs to server-side fallback, which retries a refused request on another model. Five kinds of 400 `invalid_request_error` followed.

1. **`fallbacks: Extra inputs are not permitted`.** One route lost the beta header, and adding `server-side-fallback-2026-07-01` fixed it. Another route went to a platform that doesn't take the field, so it moved to client-side fallback.
2. **``'{model}' does not support the `fallbacks` parameter.``** Claude Haiku 5.5 traffic failed because that model has no fallback models. The gateway now removes the field there and retries in client code.
3. **`'{entry}' is not a valid fallback target for '{model}'`.** A shared list will sometimes contain the requested model itself or a model outside its permitted set. A model that the caller can't access fails the same way. Lists now come from `allowed_fallback_models` on `GET /v1/models/{model}`.
4. **`List should have at most 3 items after validation, not {count}`.** Merged team lists reached four entries, and the limit is three.
5. **`duplicates an earlier entry in the fallback chain`.** After merging, two entries resolved to one model, and one was removed.

The gateway now adds `fallbacks` only on the two platforms with the beta, the Claude API and Claude Models on Google Cloud (Anthropic managed), and only for `claude-fable-5-2`, `claude-fable-5-1`, `claude-fable-5`, `claude-mythos-5-2`, `claude-mythos-5-1`, `claude-opus-5-6`, `claude-opus-5-5`, `claude-opus-5`, `claude-sonnet-5-6` and `claude-sonnet-5-5`.